`/v1/agents` is the base path for agent resources in Claude Managed Agents, where an agent is a persisted, versioned definition of a model, system prompt, tools, MCP servers and skills. A `POST` to the base path creates an agent and a `GET` lists them. Adding an ID addresses one agent, and an `/archive` suffix retires it. No delete operation exists.

| Method | Path | Operation |
|---|---|---|
| `POST` | `/v1/agents` | Create |
| `GET` | `/v1/agents` | List |
| `GET` | `/v1/agents/{id}` | Get |
| `POST` | `/v1/agents/{id}` | Update |
| `POST` | `/v1/agents/{id}/archive` | Archive |